An e-book lending service wants to manage Claude's Slack settings from code and stop staff from overriding them by hand. Before writing anything, its developer checks whether the organization qualifies.

Two conditions apply. The Claude Tag API, which scripts or Terraform configuration call to manage those settings, is available to Claude Enterprise organizations only. It is also in beta, under this beta header:

```
experimental-claude-tag-2026-10-21
```

The protection against overrides is Claude Tag read-only mode, documented as part of that beta API. It makes claude.ai and Slack refuse most manual changes to Claude Tag, with some exceptions. No endpoint controls the mode itself: an organization owner turns on **API / Terraform read-only mode** in claude.ai, on the **Advanced** tab of Claude Tag's **Slack** page. The developer's first step is confirming that the service is a Claude Enterprise organization.